A Claude API call from Python that receives a 429 response, or loses its connection, is sent again without any retry loop written by the developer. Responses with status 408, 409 or >=500 get the same treatment. This is the Anthropic Python SDK's built-in automatic retry behavior, which uses exponential backoff (progressively longer waits) and makes 2 retries unless `max_retries` is set to another value.